A workspace named "research" exists on Claude Platform after a failed create at a birdwatching-app company, yet Terraform state has no record of it. Left that way, the next apply with the Anthropic Terraform provider (`anthropics/anthropic`) can create a duplicate or fail.

The normal import procedure fixes it. Add an `import` block with the import ID, then generate the resource block:

```hcl
import {
  to = anthropic_workspace.research
  id = "wrkspc_01AbCdEf23GhIj"
}
```

```bash
terraform plan -generate-config-out=generated.tf
```

Depending on the resource, `generated.tf` lacks values that must be added there: secrets for write-only `_wo` arguments, skill files, and sensitive URLs, which are left `null`. Check the result with `terraform plan`, and finish with `terraform apply`. An object left behind by an interrupted apply is recovered through the same steps.